Many jobs in India require the credential that comes from the 10th-grade board exam. Young women who left school and lack trained subject-matter instructors can prepare for that exam through Second Chance, a program run by the education nonprofit Pratham. Grading capacity held the program back. According to Nishant Baghel, Director of Technology Innovations at Pratham, too few people were available to grade all the answers, so the women could not practice the exam enough times.